**Rename, archive, and Unarchive session**

The rename icon, the archive icon, and **Unarchive session** are hover controls in the sessions list of the Claude Code VS Code extension, where each saved conversation is a session. Hover over a session and click the rename icon to change its name, or the archive icon to archive it. **Unarchive session** restores an archived session. To reach it, turn off any filters, expand **Archived sessions**, and hover over the session you want back.